Cloud sessions in Claude Cowork keep running in the background. Cowork runs them remotely, so the sessions and their files live with your Claude account and follow you across desktop, web, and mobile. To check progress, open the session from any surface. Local sessions are the exception: on Pro, Max, and Ultra plans, tasks started on your computer before October 6 need the Claude Desktop app open for the whole task.